Getting typed Go values out of Claude's tool call arguments is a step you perform yourself in a manual loop. Reading `block.Input` does not accomplish it, as the Anthropic Go SDK types that field as an unparsed `json.RawMessage`. Declare a struct whose `json` tags match the input names, obtain the `anthropic.ToolUseBlock` variant, and unmarshal the string returned by its `JSON.Input.Raw()`.

```go
if variant, ok := block.AsAny().(anthropic.ToolUseBlock); ok {
    var in struct {
        A int `json:"a"`
        B int `json:"b"`
    }
    err := json.Unmarshal([]byte(variant.JSON.Input.Raw()), &in)
    if err != nil {
        log.Fatal(err)
    }
    fmt.Println(in.A + in.B)
}
```